Two client portfolios at a wealth management firm hold a regional bank and a drug maker, and the adviser wants to know which operating figures matter when each reports. Anthropic's `earnings-preview` skill, found in the anthropics/financial-services GitHub repository, names them by sector in its Key Metrics Framework step.

For Financials, the operational metrics are NIM (net interest margin), credit quality, loan growth and fee income. For Healthcare, they are scripts (prescriptions), patient volumes and pipeline updates. Claude uses these lists when it builds a "what to watch" framework specific to the company before quarterly earnings, so the bank's preview draws on the first list and the drug maker's on the second. The repository states that nothing in it constitutes investment advice and that its agents' drafts are for review by a qualified professional.